**Checking old instruction files**

A freelance web developer named Inés has piled up instruction files, skills and custom commands over many months. She suspects that some were written with earlier models in mind and that a few point to folders she has since renamed.

Version 2.1.283 of Claude Code added a command for this review:

```
/doctor prompt-audit
```

Typing `/checkup prompt-audit` does the same. The audit goes through her CLAUDE.md files, skills, agents and commands and looks for prompting patterns written for older models.

The same release shaped what the audit reports on Claude Code configuration. Stale paths, stale commands and instruction files that contradict each other lead the report, so Inés sees those problems first. Thinking keywords that Claude Code documents are kept, so the audit leaves those in place.